The `data-consolidate` skill of the Claude for Manufacturing plugin reads routings, the operations listed for a part, as one of the inputs it joins into a plant's working dataset. Some routings arrive with no revision on them. For that case the skill tells Claude to treat the routing as "revision unknown", and it states that such a routing is never assumed to be the current revision.